A timesheet-submission helper for a staffing agency receives a response asking for several browser actions at once. The first click fails, yet the home-made loop goes on and submits a form that was never filled in.

The loop is breaking a rule of the browser use tool's batch actions: execution stops at the first failed call. When you use the beta browser toolset in the Python or TypeScript SDK without the tool runner, your loop is what enforces this. Calls later in the same turn still get an answer, but they are not run.

```python
NOT_EXECUTED = "Not executed: an earlier action in this turn failed."
failed = False
for call in calls:
    if failed:
        results.append({
            "type": "tool_result",
            "tool_use_id": call.id,
            "toolset_name": call.toolset_name,
            "content": NOT_EXECUTED,
            "is_error": True,
        })
        continue
    result = browser.tool_result(call)
    failed = bool(result.get("is_error"))
    results.append(result)
```

Here `browser` is the driver and `calls` holds its `tool_use` blocks from the response.